**Porting a general error clause between Python and TypeScript (Claude API)**

A developer moving Claude API error handling from Python to TypeScript needs a base class for the clause that handles remaining API errors. The Python code may catch `anthropic.APIStatusError` there, but that name does not carry over, because the TypeScript SDK lacks it. The base class that the two SDKs have in common is `APIError`, written `anthropic.APIError` in Python and `Anthropic.APIError` in TypeScript.